**Our OAuth code isn't written yet. Any tool that can hand me a token so I can test Claude against the MCP server today?**

The MCP inspector can walk you through it. With Node.js installed, start it:

```bash
npx @modelcontextprotocol/inspector
```

1. In the left sidebar, set **Transport type** to **SSE** or **Streamable HTTP**.
2. Enter the URL of your Model Context Protocol (MCP) server.
3. Click **Open Auth Settings** in the right area.
4. Click **Quick OAuth Flow** and authorize on the OAuth screen.
5. Under **OAuth Flow Progress**, click **Continue** until **Authentication complete** appears.
6. Copy the `access_token` value.

Paste it into the `authorization_token` field of the server definition in `mcp_servers`, which the MCP connector (beta) on the Claude Messages API uses. This route is meant for testing.